**URL sources accepted by `web_fetch` from release 0.20.0**

The `web_fetch` tool was restricted in self-hosted Claude Managed Agents 0.20.0 to URLs that come from certain sources. As a result, it refused some fetches that had succeeded on 0.18.0. A system prompt is one example of a place outside those sources. For a URL that originates somewhere like that, the fix is to send it in a user message.